Mariana runs the internal platform team at a logistics company. A nightly build bot has been a member of her staging workspace for months, and it now needs a different role there. Her first idea is to remove the bot and add it back with the new role.

The Claude API has a direct route. The bot is a service account, and the Update Service Account Workspace Member endpoint, part of the beta organization API, changes a service account's role in a workspace. Mariana sends a POST request to this path:

```
POST /v1/organizations/workspaces/{workspace_id}/service_accounts/{service_account_id}
```

She puts the new role in the body as `workspace_role`. The call needs an OAuth access token with the `org:admin` scope, since Admin API keys are not accepted. It works only on explicit memberships, and neither the workspace nor the service account may be archived.